# Removing a community skill with the Legal Builder Hub

The Legal Builder Hub is a plugin in Anthropic's claude-for-legal GitHub repository. It helps users discover and install community legal skills from GitHub registries. It also includes a skill named `uninstall`, invoked as `/uninstall`, which removes a community skill that was installed through the hub. The command takes one argument, shown in its argument hint as `[skill name]`. It is intended for full removal, the kind of request a user phrases as "uninstall [skill]" or "remove this skill", as opposed to merely disabling the skill.

The `uninstall` skill is short because the detailed procedure is kept elsewhere. A reference skill called `skill-manager` holds the uninstall, disable and re-enable workflows. Claude is told to load `skill-manager` before doing substantive work and to run its `uninstall` workflow against the named skill.

What the `uninstall` skill adds directly is a set of four safety rules:

1. Only uninstall community skills installed through this hub.
2. Never uninstall a first-party plugin's skill.
3. Confirm before removing files.
4. Log the uninstall.

The first rule depends on records. To establish that a skill came through the hub, Claude is instructed to check the installed starter pack table in CLAUDE.md and the install log at this path:

```
~/.claude/plugins/config/claude-for-legal/legal-builder-hub/install-log.yaml
```

If the named skill is not recorded there, the instruction is to refuse the request and tell the user.